**Self-test: going live with Enterprise Frontier Safeguards**

These three problems concern Enterprise Frontier Safeguards (EFS), in beta, on Claude Platform on AWS.

**Problem 1.** An organization has a Legacy Zero Data Retention (ZDR) arrangement and wants its production workspace, which is on **Legacy ZDR**, to adopt EFS. Can an administrator convert it in the Claude Console?

*Answer.* No. The Console marks the **Enterprise Frontier Safeguards** card **Ineligible** for an existing workspace on **Legacy ZDR**. The administrator creates a new workspace and selects the card during creation. Traffic remains on the existing workspaces until the setup check is finished.

**Problem 2.** The administrator selects a bucket that no other workspace uses, then saves. A developer wants to send real traffic right away, reasoning that a new workspace has no earlier storage setting. Is the developer right?

*Answer.* No. Until the bucket selection takes effect, Sealed Safety Data (the prompts, responses and model reasoning that Anthropic encrypts in its own format) might go to Anthropic-managed storage, even from a new workspace. Only test requests with no sensitive data should be sent until 10 minutes have passed since the first new object arrived under `slab/` or `safeguards-data/slab/` in the bucket.

**Problem 3.** After the save takes effect, does Anthropic keep reviewing the workspace's prompts and responses, and can the team keep that review alongside EFS?

*Answer.* Neither is the case. Saving makes the Claude Console turn Anthropic Human Review off for the workspace, and with EFS it is always off. Once the change takes effect, the small, specialized team at Anthropic no longer reviews the workspace's new prompts and responses. Reviewing Safety Cases becomes the job of the customer's own team.